A product analyst asks for several charts over a few weeks and wonders whether they will look like one family or like a pile of unrelated plots, and also whether he is limited to a fixed menu of templates. The graphing skill in the claude-tag-data-viz plugin (anthropics/claude-tag-plugins) splits the work in two. Claude writes the plotting code itself. The kit, a Python module named chartkit, supplies only the parts that should stay consistent across every chart: typography, color derivation from the background, the title and caption frame, and offline HTML packaging. Everything about the chart itself is left to Claude's judgement applied to the data at hand. The analyst therefore gets matching fonts and framing across charts, while each chart's form is decided from its own data.